A teacher who writes "my students are at different levels" has given an implicit signal, and one who asks outright to differentiate, tier or scaffold a lesson has given an explicit one. Either should bring in the same agent skill, and its description says that loading comes first, ahead of any clarifying question on the lesson, tiers or student levels. The skill in question is `k12-lesson-differentiation`, which Anthropic publishes in the GitHub repository anthropics/k12-teacher-skills.